An API/OAuth integration with Zoom Contact Center needs an OAuth app identity and a credential for OAuth token exchange. To get both, a developer opens Zoom Marketplace -> OAuth app -> App Credentials. According to the contact-center skill of the Zoom plugin (in Anthropic's knowledge-work-plugins repository), the app identity goes in the environment variable `ZOOM_CLIENT_ID`, while the token exchange uses `ZOOM_CLIENT_SECRET`. The skill lists each of the two as required for this kind of integration.